**Briefing: the Boltz plugin for Claude Code**

Boltz is a plugin in the Claude plugin marketplace on claude.com. Its listing is at https://claude.com/marketplace/plugins/boltz, and it describes the plugin in one sentence: "Predict structures, screen molecules and proteins, and design binders with Boltz from Claude Code."

That description names three kinds of work:

1. **Structure prediction.** The plugin lets a user predict structures with Boltz.
2. **Screening.** It lets a user screen two kinds of candidates, molecules and proteins.
3. **Binder design.** It lets a user design binders, meaning molecules intended to attach to a target.

The sentence also says which tool does the work and where the user works. All three tasks are carried out with Boltz, and the user reaches them from Claude Code.

Besides the description, the marketplace entry carries an install option, a "View source" link that leads to the plugin's source, and an install count. The count read 197 when the listing was recorded. A reader who wants to examine how the Boltz plugin is built can follow the "View source" link from the same page that offers the installation.